Signing out of Claude for M365 deletes both copies of the sign-in (the browser copy and the one in Office-provided storage) and the connector tokens from the storage that the add-in is using. Other Claude task panes that share that storage sign out too. An Office app with its own storage keeps its sign-in and connector tokens until the user signs out there as well; on macOS each Office app has its own storage, and on Windows two Office apps can have separate storage. Tokens kept by Microsoft's sign-in library are not deleted.